After a product launch, a toy manufacturer's developer tries to remove the team's busiest Claude project. The call is refused, and she wonders whether it left the project half erased.

The refused request deleted nothing, although sessions that an earlier request for the project deleted stay deleted. For a project in the new projects experience, Claude Platform's Compliance API answers `DELETE /v1/compliance/apps/projects/{project_id}` with a 409 when any of these is true:

- The project has more than 5,000 sessions.
- A chat is connected to the owner's computer.
- The project holds a session that the endpoint cannot delete, such as a thread connected to the owner's computer or a thread session that another user owns or started.

The message says the project "was not deleted as it has sessions attached to it that this API cannot delete." Retrying returns the same response until the cause is removed.